A release-automation agent needs two kinds of secrets: a login for a GitHub tool server and a key that a deployment command-line tool picks up from its environment. The developer is sketching a small secrets service of her own to hand both out.

Claude Managed Agents provides vaults for this job. A vault is the credential store, holding credentials that Anthropic manages on the developer's behalf, and it takes two categories. MCP credentials, of type `mcp_oauth` or `static_bearer`, authenticate to MCP (Model Context Protocol) servers, which covers the GitHub connection. Environment variables, of type `environment_variable`, serve clients that authenticate through an environment variable and send the secret verbatim, which can cover the deployment tool; this type is not yet supported on self-hosted sandboxes. She attaches the vault by listing its ID in `vault_ids` when creating the session.